**Questions and answers on the Crossbeam plugin for Claude**

**What data does Claude reach through the plugin?**
The Crossbeam listing in the Claude marketplace says that the Crossbeam MCP Server, the server behind the plugin, lets Claude securely access a user's partner and account data.

**What shows up in the chat?**
By the listing's account, the server surfaces overlaps, partner activity and warm paths, and it does so directly in chat.

**How many tools come with it?**
Sixteen tools are listed.

**Which of them start with "find"?**
There are five: `find_new_accounts`, `find_overlapping_accounts_and_leads`, `find_overlapping_partners`, `find_partner_recommendations` and `find_partner_shared_contacts`. Overlaps are one of the things the server is said to surface, and two of these five names contain the word "overlapping," one paired with accounts and leads and the other with partners.

**Are any tools named for a wishlist?**
Three of the 16 are. They are `invite_wishlist_companies`, `open_wishlist_invite_picker` and `get_partner_wishlist`. The first two also contain the word "invite."

**Does the plugin list a search tool?**
One tool name starts with "search," and it is `search_crossbeam_knowledge`. It is also the only one of the 16 whose name includes "crossbeam."

**Does the listing explain how each tool is called?**
The listing presents the tools as a list of names, without parameters or individual descriptions.